**Building a status dashboard for agent runs on Claude Managed Agents. What does the session tell me that I could display?**

Your application receives three categories of events from a Claude Managed Agents session (beta): session events, span events and agent events. Between them they report two things, the state of the session and the progress of the agent.

A couple of examples map well onto a dashboard. `session.status_idle` is a session event which signals that the agent has stopped and is waiting for input, and `session.error` is how the session reports errors. `agent.message` is an agent event that carries the agent's response text. These received events are the counterpart of the `user.*` and `system.message` events that you send.